Ruth leads quality assurance at a game studio and has tuned two test agents over many weeks. She wants the lead agent to delegate only to those saved agents and never to make up a helper on the spot.

In Claude Managed Agents (beta), a helper that is defined on the fly and not saved is an inline agent. Within a `multiagent_20261001` configuration, `subagents` (session threads) and `workflows` (runs following an agent-written plan) each have an `inline_agents` setting that defaults to enabled. Ruth disables it in both places. Wherever it's disabled, the matching `predefined_agents` list must name at least one agent.

```json
"multiagent": {
  "type": "multiagent_20261001",
  "subagents": {
    "type": "enabled",
    "inline_agents": {"type": "disabled"},
    "predefined_agents": ["UI_TESTER_ID", "LOAD_TESTER_ID"]
  },
  "workflows": {
    "type": "enabled",
    "inline_agents": {"type": "disabled"},
    "predefined_agents": ["LOAD_TESTER_ID"]
  }
}
```

The IDs are placeholders; the call is `POST /v1/agents` with `anthropic-beta: managed-agents-2026-04-01`.